**Why a Linux-packaged Claude Code has not updated itself**

If Claude Code on a Linux machine stays on an old version and it was installed from a package repository, that is expected: Claude Code's own auto-update does not handle these installs, and upgrading is left to the regular system upgrade routine. An Alpine user runs `apk update && apk upgrade claude-code`. On Fedora or RHEL the command is `sudo dnf upgrade claude-code`. Debian and Ubuntu users run `sudo apt update && sudo apt upgrade claude-code`. In all three package managers, the package to upgrade is named `claude-code`.